While reviewing a junior colleague's pull request, a team lead at an accounting software company notices that every data-returning function on their MCP (Model Context Protocol) server converts its result into a JSON string by hand before returning it.

Those functions are MCP resources, which expose data to clients, and the manual step is unnecessary. The MCP Python SDK serializes a resource function's return value automatically. A function can return an ordinary Python list:

```python
@mcp.resource(
    "docs://documents",
    mime_type="application/json"
)
def list_docs() -> list[str]:
    return list(docs.keys())
```

The lead asks the colleague to remove the conversion code, return the native values and keep `mime_type="application/json"` as the hint to clients that the data is structured JSON.